Market-research reports at one startup are assembled by a lead Claude agent that sends helper agents off to study individual competitors. Reports arrive slowly, and tuning so far has touched only the lead agent.

Those helpers are subagents, and in a measured latency search on the Claude API their model and effort form a separate axis. It is searched the same way as the main model's: the current-generation models that the account can call, crossed with the effort levels each accepts, measured on the project's eval.

The cost limit per task is not checked agent by agent. It applies to the whole configuration, lead agent and subagents together. A pricier setting for the helpers is judged by whether the total cost of one report task stays within the limit that the startup set.